**Do I need a user profile ID to fetch an eligibility list? I want to browse them and pull down the contents of one using Python.**

None of the three paths includes a user profile ID, even though the beta resource sits at `client.beta.user_profiles.eligibility_lists` in the Anthropic Python SDK. Browse with `list(**params)`, which calls GET /v1/user_profiles/eligibility_lists and returns a `SyncPageCursor[BetaEligibilityList]`. Fetch a single list with `retrieve(eligibility_list_id)`, which calls GET /v1/user_profiles/eligibility_lists/{eligibility_list_id} and returns a `BetaEligibilityList`. For the contents, use `download(eligibility_list_id)`: it calls GET /v1/user_profiles/eligibility_lists/{eligibility_list_id}/content and returns a `BinaryAPIResponse`.

```python
content = client.beta.user_profiles.eligibility_lists.download(eligibility_list_id)
```